Convinced that two customers' chats had been crossed, the developer of a bike-shop repair assistant spent an afternoon auditing session IDs. The trigger was a 400 error from Claude Fable 5.2 reading `The block is bound to a different conversation`.

The message has a broader meaning than its wording suggests. On Claude Fable 5.2 and Claude Mythos 5.2, it says the request failed the Claude API's prefix check. That check tests whether anything before a thinking block, which holds the model's reasoning, has changed since the model produced the block. An edit within a single customer's chat is enough to fail it.

The places to look are the `system` prompt, the `tools`, and every earlier message. Compare the failing request with the previous one in that conversation and find what was changed, reordered, or removed. Assistant turns must also go back exactly as returned, every block in the same order.